**Q: When a Zoom Smart Summary fails to start, can my app tell whether the host said no or the request just expired?**

It can, through a single boolean. The Zoom Meeting SDK for Windows reports a failed start of Smart Summary with `onFailedToStartSmartSummary(bool bTimeout)`, a callback on `IMeetingAICompanionSmartSummaryHelperEvent`. A `bTimeout` value of true means that the request timed out. A value of false means that the host or cohost declined the request. The AI Companion example in the Zoom plugin, part of Anthropic's knowledge-work-plugins repository, branches on the flag like this:

```cpp
void onFailedToStartSmartSummary(bool bTimeout) override {
    if (bTimeout) {
        // Request timed out
    } else {
        // Host/cohost declined the request
    }
}
```